`pause_turn` resumptions and tool-result-only requests both continue the current turn for the purposes of `max_uses`, the cap on advisor calls in the Claude Messages API's beta advisor tool. A request stays in the turn if it resumes after `pause_turn`, or if its last message contains nothing but `tool_result` blocks. Whatever advisor calls the executor model made in earlier requests of that turn are already counted. Resuming with a resumption token (Resumable Messages, beta) differs, because the cap then applies per request.